**How to add, change or delete a telemetry destination without an API key**

According to Anthropic's Claude changelog entry of December 16, 2026, API keys can view and test telemetry destinations but cannot modify them. This holds for Admin API keys as well, so switching from an ordinary Console API key to an Admin API key will not let you make the change. Pick one of the three methods below.

**Method 1: the Console.** Open the OpenTelemetry settings in the Console and add, change or delete the destination there.

**Method 2: the ant CLI.** The ant CLI is the command-line tool invoked as `ant`. As an admin, sign in with this command:

```
ant auth login --admin --profile otel-setup
```

The command carries the `--admin` flag and the profile name `otel-setup`. It has to be run as an admin, and that admin sign-in is what allows a destination to be added, changed or deleted from the CLI.

**Method 3: a service account.** Use a service account's `org:admin` token. The changelog also calls this the service account's admin token. It can add, change or delete a telemetry destination, which is exactly the set of actions that Console API keys and Admin API keys can't perform.

If all you need is to view a destination or test it, none of these three methods is required, because an API key still handles both actions.